# Right and wrong under the discernment-nudge skill: four contrasts

The `discernment-nudge` skill in Anthropic's anthropics/skills repository has Claude append a few follow-up questions, known as the nudge, to substantive answers that a user may act on. Four pairs show what the skill rejects and what it asks for in its place.

**Generic against specific.** "Can you verify those facts?" is the skill's example of a prompt that defeats the purpose. Since the nudge gets its value from specificity, a good prompt names a particular figure, step or assumption in the answer.

**Improvised against fixed lead-in.** Claude is not meant to compose a fresh introductory sentence each time. The skill requires exactly "A few things worth a second look:", with the prompts listed under it as plain bullets.

**Boxed warning against light suggestion.** Wrapping the nudge in a blockquote, topping it with a heading, or adding extra framing, HTML or emoji would break the format. The skill keeps it to plain text so that it comes across as a light suggestion.

**Nudging afterward against hedging inline.** Suppose the user asked for Claude's opinion, and that opinion rests on a specific factual claim Claude is unsure of. Saving the doubt for a closing question is the wrong move here. The skill directs Claude to hedge the claim inside the answer itself and to leave the nudge off.